Workouts in a strength-coaching app last about 50 minutes, with long gaps between check-ins. Its developer hunts for a setting that would make Claude's server keep the chat alive for the whole session.

No such setting exists for message threads, the beta Messages API feature (header `message-threads-2026-08-12`) that stores a conversation briefly so later requests carry only new messages. The API sets the retention time itself, each time it stores a response. Five minutes is the figure to expect. The API might choose a longer time, never more than 1 hour, and the choice might differ from one response to the next, so a thread that outlasted one long rest says nothing about the next one. The app shouldn't rely on the extra time. It should send each continue request and, on a 404 with `thread_not_found`, replay the full conversation in a new create request.